One governed dataset for revenue, rather than forty plausible candidates, removes most of the ambiguity problem before an analytics agent starts searching, according to Anthropic. Keeping canonical models up to date begins in the same place, as the repository defining those models is where currency is most naturally enforced, which makes it the first defense against stale data. Both roles belong to the data foundations layer of the stack described in "How Anthropic enables self-service data analytics with Claude" (June 2026), with ambiguity as its primary target.